To target web elements more reliably than pixels alone allow, Anthropic has agents read a page's structure in addition to viewing a screenshot. The agent then acts on a particular field or button instead of a position on the screen. On the Claude Platform, this is the job of the browser use tool, which carries computer use (agents clicking, typing, and scrolling from screenshots) into web applications. It shares the updated computer use tool's multi-action turns, in which Claude takes several actions in one turn.